**Q: I've pulled company logos from Clearbit before, so I assume the S&P Global funding-digest skill does the same for its slide. Does it?**

It doesn't. The funding-digest skill in S&P Global's partner-built plugin (anthropics/financial-services repository) tells Claude not to use Clearbit (`logo.clearbit.com`), which the skill describes as deprecated and consistently failing. Other hosted logo services are set aside as well: according to the skill, the external logo CDNs Brandfetch, logo.dev and Google Favicons require API keys or are blocked by network restrictions. Claude is directed to a local pipeline instead, which tries the `simple-icons` npm package and falls back to a logo made from the company's initial.